**Test plan: approval handling in an app that uses Managed Agents async tools**

With async tools in Claude Managed Agents (beta, header `managed-agents-2026-04-01`), the agent calls tools from scripts, and other work continues while one call awaits confirmation. The tests below target an application whose custom tool, `pay_invoice`, takes a risky step.

**1. Out-of-order approval.** Leave one call unconfirmed and allow a later one. The application should stay correct if the later call starts first, because the platform can start an allowed call while an earlier call still waits.

**2. State drift.** While a shell call awaits confirmation, have another call modify a file that it reads, the shell's working directory or an environment variable. The test passes if no safety property depended on that state staying as the reviewer saw it. A confirmation extends to the call's input only, not to the files or shell state that the call reads.

**3. Alternate route.** List every tool that could move the money. With the payment call pending, verify that each route has its own gate, since the agent can accomplish the same goal differently before anyone answers.

**4. Agent-asserted approval.** Send the handler an input that claims the payment is approved while no approver has acted. Expect a refusal. Approval records must be filled from the approver and from nothing that the agent sends.

**5. Agent-supplied values.** Include a payee and an amount in the input. Expect the handler to reject or ignore them and to look both up in your own records using the invoice ID. A refund tool follows the same pattern: it accepts only the refund's ID and looks up the payee.